Workspace-level geography settings are locked on one platform that nonetheless offers data residency in the Messages API: both workspace geo, which covers data at rest, and the workspace's inference geo settings are not configurable. Requests there can carry `inference_geo` on Claude Haiku 5.5; Sonnet 4.6, 5, 5.5 and 5.6; Opus 4.6, 4.7, 4.8, 5, 5.5 and 5.6; Mythos 5, 5.1 and 5.2; and Fable 5, 5.1 and 5.2. That platform is Claude Models on Google Cloud (Anthropic managed).